**Before I open a PR adding timers around our Claude API calls: is it okay to leave them always on in the app code?**

Put them elsewhere. Timing code added to measure latency goes in the eval's runner, meaning the harness that executes your project's quality tests. If the application has no logging of its own, the alternative is to add the timing behind a flag.

The runner is a natural home because a latency change counts as a win only when two things hold on your workload: the eval shows that quality held, and a measurement shows that the wait fell. When you use the timers, time the current setup beside the change in one run, on the same tasks and from the same client. A timed run is billed, so get the spend approved first.